Anthropic's time-matters sentence is a single line of prompt text that asks a Claude API agent to avoid unnecessary delay. It goes at the end of the task in the agent's first `user` message, after a blank line:

```
<the task>

Time matters here: do not spend time that can be avoided, and the earlier a correct result is obtained, the better.
```

It was measured on Claude Opus 5.5 together with an elapsed-time clock, a marker such as `[elapsed 252s]` added before every request, and the measured runs used exactly this wording.